A game-localization-tools studio already keeps a secret for the calls that bring new customers onto Anthropic's safeguards program. Its backend developer is now writing a one-time script to hook up the studio's own cloud storage and create the workspace for customer traffic, and he is about to reuse that same secret to save a step.

He needs a different credential. When a company sets up its organization to offer Enterprise Frontier Safeguards (EFS) on Claude Platform through the Admin API, connecting the bucket and creating the EFS workspace follow the Admin API steps for customer-owned storage. Those steps use a credential from the "Authenticate your requests" procedure. The credential for onboarding calls is not the one to use here.

The script should therefore load a credential obtained through "Authenticate your requests," with the onboarding credential kept for onboarding calls.